**Q: Does the name of an org-wide Claude skill matter? Ours are things like "mkt-v2-final."**

It does, and that name should change. When an owner on a Claude Team or Enterprise plan provisions a skill for the organization, it becomes available to everyone in **Customize > Skills**. A good name lets those users understand the skill's purpose at a glance, and "mkt-v2-final" tells a colleague very little. Something like "Marketing campaign brief writer" states the job plainly.

Clear names also help because users can toggle individual provisioned skills off for themselves, and a descriptive title makes it easier to see which skill is which. If you choose "Create a skill" in **Organization settings > Plugins & skills**, you enter the name, along with the description, in the modal before clicking "Create."